**89.01%, 1.61 seconds, $0.0004**

These three figures were the accuracy, the 95th percentile response time and the cost per request reported for one routing example with Claude. They describe that single example as recorded in a reference answer from July 2024. Reference answers in the Claude Cookbook "Retrieval augmented generation" guide's evaluation set also count average cost per classification and 95th percentile response time among the key metrics for a Claude ticket classification system.